No approval step stands between an interested engineer and a call about Model Context Protocol (MCP) use in financial services. A person can show up to listen, or go further and contribute, without first being approved. That open arrangement is how the Financial Services Interest Group, the MCP interest group known as FSIG, runs its calls.